Auditability is something a prompt can request from Claude. If someone must be able to check an answer claim by claim, instruct Claude to supply quotes and sources for everything it asserts. A summary of market reports, for example, would carry a citation alongside each point. Besides making review possible, this works against incorrect or context-inconsistent output, although it cannot prevent all of it. The approach is called verifying with citations and is one of the basic strategies for minimizing hallucinations.